# Letter to a new teammate on output formats in Agent Skills

Welcome. You asked how we tell Claude what output should look like when we write an Agent Skill, meaning a `SKILL.md` file of task instructions. We use templates and examples.

With a template, decide first how much variation the result can tolerate. API responses and data formats are strict cases, so introduce the template with "ALWAYS use this exact template structure". If adapting to the material is useful, write "Here is a sensible default format, but use your best judgment based on the analysis".

Take an analysis report. Either way it opens with `# [Analysis Title]` and continues through Executive summary, Key findings and Recommendations. The strict form specifies a single-paragraph overview, three findings backed by data and a numbered list of actionable recommendations. The flexible form leaves prompts like "[Adapt sections based on what you discover]" and "[Tailor to the specific context]", then adds "Adjust sections as needed for the specific analysis type."

Commit messages suit examples, which are input/output pairs. One pair looks like this:

````markdown
Input: Fixed bug where dates displayed incorrectly in reports
Output:
```
fix(reports): correct date formatting in timezone conversion

Use UTC timestamps consistently across report generation
```
````

The sample Skill that this comes from has two more pairs, with the subject lines `feat(auth): implement JWT-based authentication` and `chore: update dependencies and refactor error handling`. The `chore` message has a bulleted body. After the pairs, the Skill spells out the rule: "type(scope): brief description, then detailed explanation."